**Refreshing user identity in a Zoom Contact Center app**

Keeping user and session identity current in a Zoom Contact Center app scenario calls for explicit refresh paths, and the two named ones are `authorize` and `getAppContext`. A flow built as a progressive web app (PWA) carries a separate warning: it should not rely on the `x-zoom-app-context` header. Both points come from the partner-built Zoom plugin for Claude, in the Security and Identity part of its Contact Center architecture and lifecycle document.